**Q: I run an orchestrator with several agents talking to MCP servers. What do I actually gain if servers switch to state handles?**

SEP-2567, the Model Context Protocol (MCP) proposal created on 2026-03-11, points to three gains from explicit state handles, which are server-minted identifiers such as a `basket_id` passed through later tool calls. First, the model decides what state is shared and what is isolated. Second, list endpoints such as `tools/list` become cacheable across what used to be session boundaries. Third, and most relevant to your setup, agent orchestrators can freely share or not share application state as needed. These describe the design as accepted in SEP-2567; later protocol changes appear in the current MCP specification and its changelog.